**Q: Hi! Hobbyist here. I've been chatting with Claude Sonnet 5.5 on claude.ai and trying to coax it into revealing its hidden setup text. Is there an easier way?**

Much easier: the text is public. On claude.ai and in the Claude apps, Claude Sonnet 5.5 runs with a system prompt, which is the name for the setup text you're describing, and you can read it here:

https://platform.claude.com/docs/en/release-notes/system-prompts/claude-sonnet-5-5

Note the scope of that page. It shows the prompt used on claude.ai and the Claude apps, and it is specific to Claude Sonnet 5.5. Since claude.ai is where you've been chatting with that model, it is the prompt you were trying to extract.